**Q: I've heard the clinical-trial-protocol skill's FDA template requires screening to happen within 28 days of enrollment. True?**

Not quite. In Section 8.1 (Efficacy Assessments) of that template in anthropics/healthcare, "within 28 days prior to enrollment" is only an example. The instruction is to state the time frame before enrollment within which screening procedures and evaluations must be performed. Alongside that window, the author discusses the sequence of events during screening and any decision points on participant eligibility. If a separate screening protocol is developed, 8.1 should describe how it will be used to identify participants for the study. Any special conditions that must be achieved during enrollment and/or initial administration of the study intervention also get discussed.